Weighing several design approaches and their trade-offs before committing to one leads to better architectural decisions, and agentic coding tools are said to make that exploration quick. The same tools, Claude Code among them, are credited with discovering edge cases and generating tests automatically, raising quality while cutting manual effort. Anthropic makes both claims in The Code Modernization Playbook, in its discussion of treating AI like a thought partner during modernization.